A managed-agent session may have no open Office app, and so no live PowerPoint document to drive. For those sessions, the Meeting Prep Agent plugin in the Claude marketplace includes a component that works headless: it writes a .pptx presentation file to disk and does not control a document in a running copy of PowerPoint. The plugin's listing gives this component the name pptx-author.